**Q: New admin here. If I deny a connector request, can people simply ask for the same connector again? Is there a way to stop that?**

Denying and blocking are separate effects in the Claude API's beta Organization endpoints. The Deny Connector Request call acts on the organization's Connector Request for one directory connector:

```
POST /v1/organizations/connector_requests/{directory_connector_id}/deny
```

Every member waiting on that request is denied. To stop future requests too, send the denial with `block`: the connector is then also blocked, so members can no longer ask for it. The block on further requests comes from `block`, while the denial itself covers the members currently waiting.